The gap table in the canva-creator skill (Anthropic's small-business plugin) records one row per template slot per design, with columns for date, slot name, slot kind, available asset and status. An example row shows `Product1_Image` on Jun 9 as an image slot with no asset and the status **MISSING**. When a Canva template has more image slots than the brief supplies photos, the skill pauses and offers the owner three choices: reuse the same photo across all slots, send more photos, or pick a simpler template with fewer slots. No generation calls happen until the owner picks, because empty slots come out as Canva's default landscape placeholders.